SEP-1024 (created 2025-07-22, status Final) treats social engineering as a threat in one-click installation of local Model Context Protocol (MCP) servers, because users grow comfortable running commands labeled "MCP servers" without proper scrutiny. The consent dialog it requires from MCP clients counters this by forcing users to consciously review commands before execution. The proposal warns of sophisticated obfuscation as a remaining risk: advanced attackers may craft commands that appear legitimate. For authoritative requirements, the current MCP specification takes precedence over this historical record.